**Q: Quick cheat sheet of Claude Console organization roles? Specifically, are they a ladder where each one includes the one below?**

Not a ladder. Every role includes the Playground, and the three middle roles each add one separate permission on top of it:

| Role | Permissions |
| --- | --- |
| `user` | Playground only |
| `claude_code_user` | Playground and Claude Code |
| `developer` | Playground and managing API keys |
| `billing` | Playground and managing billing |
| `admin` | Everything above, plus managing users |

So `billing` doesn't bring API key management with it, and `developer` doesn't bring Claude Code. Only `admin` combines them, and only `admin` manages users. These names apply to Claude Console organizations; Claude Enterprise organizations use a different role set, and workspace roles are separate too.